**Q: Status flipped to Live 40 minutes ago. Added the connector, saw no sign-up prompt. Bug?**

Probably not yet. The **Continue with Claude** dialog box, which lets people sign up for your product when they add your connector in Claude (a beta feature), reaches users within about 2 hours after Anthropic turns it on. If that happened less than 2 hours ago, wait and try again. The first check whenever the dialog box is missing is whether Anthropic has turned it on at all. Look at the **Sign-up with Claude** column in the connector's row on your OAuth app's **Settings** tab in the Claude Console: **Test link only** means that the dialog box appears only on the test page.